Body text and bullets at 12-14 pt regular, with section headers a step above at 14-16 pt regular, are the typical sizes for running content on a pitch deck slide. Bold is used higher up: 18-22 pt for a subtitle or definition and 40-48 pt for the slide title. Template specifications can change these ranges. The figures come from the font size guidelines of the Pitch Agent's pitch-deck skill in the anthropics/financial-services repository.